The on-call engineer for a language school's lesson planner wants to know which failed installs to retry and which to hand to someone else. The install connects the planner's MCP server to Claude.

Setup of an MCP tunnel in Claude Enterprise logs `init failed` with the cause, and several causes can't be fixed in the install's own files:

| Setup error | Action |
| --- | --- |
| 400 for your organization's configuration | Contact your Anthropic account team. |
| 403 with `Tunnel management API is not enabled` | Contact your Anthropic account team. |
| 400 for a disabled or revoked customer-managed encryption key | Have the key turned on again. |
| 503 | Run setup again later with the same token. |

Of these, only the 503 calls for simply waiting and retrying, and it needs no new token. For the others, the cause is corrected first and setup is run again afterward.